**`CLAUDE_CODE_DISABLE_STRUCTURED_OUTPUTS` and `CLAUDE_CODE_DISABLE_EXPERIMENTAL_BETAS`**

`CLAUDE_CODE_DISABLE_STRUCTURED_OUTPUTS=1` removes only the structured-output format from Claude Code's `output_config` body field, and it requires Claude Code v2.1.288 or later. `CLAUDE_CODE_DISABLE_EXPERIMENTAL_BETAS=1` reaches further, taking out both the format and the task budget settings, but it leaves effort in place. Developers use either one when an LLM gateway's upstream returns `400` errors naming `output_config`.

```bash
export CLAUDE_CODE_DISABLE_STRUCTURED_OUTPUTS=1
```